**Can our issue tracker open Claude Code with the ticket text already filled in?**

*We'd love a "Fix with Claude" button on each ticket, so nobody has to copy the description over by hand. Is there any way to do that for cloud sessions?*

Yes. Claude Code cloud sessions, which run Claude Code on cloud infrastructure and start from claude.ai/code, can be pre-filled through the URL. Add query parameters to the claude.ai/code address and the new-session form opens with the prompt, the repositories and the environment already set. Your button only needs to build that link with the issue description as the prompt:

```text
https://claude.ai/code?prompt=Fix%20the%20login%20bug&repositories=acme/webapp
```

Cloud sessions are available on Pro, Max, Ultra and Team plans, and for Enterprise users whose seat includes Claude Code.